Remote MCP server connection instructions are server-specific. Each company that deploys a remote MCP server, meaning a server that offers services and tools remotely over the MCP protocol, provides the instructions for connecting to it. A developer using the Anthropic MCP connector API with the Claude API therefore follows the directions published by the company behind the chosen server.